The TrueGradient Planning Analysis plugin, a set of five skills for demand, supply and inventory questions, has a prerequisite: it requires the TrueGradient connector. That connector is published in Claude's connector directory. Among the items included with the plugin is a connection named Truegradient, which connects to `mcp-server.truegradient.ai`.